**`Enabled` in an MCP toolset: false once, true per tool**

`Enabled` appears at two levels of `anthropic.BetaMCPToolsetParam`, the Go type that configures a server's tools for the Claude API's beta MCP connector. Setting it to `anthropic.Bool(false)` in `DefaultConfig` and to `anthropic.Bool(true)` in a `Configs` entry for each permitted tool produces allowlist mode. The example below permits `search_tickets`.

```go
&anthropic.BetaMCPToolsetParam{
    MCPServerName: "my-server",
    DefaultConfig: anthropic.BetaMCPToolDefaultConfigParam{Enabled: anthropic.Bool(false)},
    Configs:       map[string]anthropic.BetaMCPToolConfigParam{"search_tickets": {Enabled: anthropic.Bool(true)}},
}
```